An endocrinologist's trial measures a lab value on a numeric scale, and patients start at very different levels. He needs a main analysis that compares the treatment groups while accounting for where each patient began.

For a continuous primary endpoint like his, Anthropic's clinical-trial-protocol skill (anthropics/life-sciences) specifies ANCOVA, or analysis of covariance, in Section 9.4.2 of the generated protocol:

```
Y = Treatment + Baseline_Value + Age + Sex + [Stratification_Factors] + Error
```

The `Baseline_Value` term addresses his concern, since each patient's starting measurement enters the model along with age, sex and the trial's stratification factors. The bracketed term is a placeholder that the protocol fills with the actual factors.

The results to report are least squares means, the treatment effect expressed as a difference, its 95% confidence interval, a two-sided p-value and the effect size. The analysis population is Intent-to-Treat, or modified Intent-to-Treat where specified.